Whether an edit is stored right away depends on the kind of control you touch on the Inference hooks settings page (Claude Enterprise). Picking an option is enough for **Mode** and for **Files over the limit**. Flipping a check switch brings up a confirmation, after which it saves by itself. Numbers need one more action: the prompt timeout, **Prompt verdict timeout (ms)**, is stored with **Save changes**, and the two beta file check numbers, **File verdict timeout (ms)** and **Largest file size (MB)**, are stored with that button or Enter. An unwanted edit to those two is dropped with **Discard**.